Seeing two prompts before mods in a Claude Code dev-mods folder load is expected in default, acceptEdits or plan mode on some managed setups. The engine asks about the folder, and a second question naming the organization follows; bypass mode, and auto while its classifier runs, show just that second one. Choosing `Not now` refuses the mods with `you answered Not now (forceHotReloadPrompt); <plugin> was not loaded`, while `Turn them on` loads them in that session. Either choice lasts for the process, across reloads. The extra question comes from `sec-default`'s `forceHotReloadPrompt` option.